Listing tasks, getting a task and cancelling a task are the actions named by three tools in a Claude marketplace plugin: `list_tasks`, `get_task` and `cancel_task`. A fourth tool, `clear_client_reference`, has a name that refers to clearing a client reference. All four are part of InfoTrack, the plugin that brings legal, property and compliance searches for Australia into Claude.